Seven skills divide up the work of building a Claude Code plugin in one of Anthropic's own plugins. Skills are handled by skill-development, agents by agent-development and slash commands by command-development. Configuration falls to plugin-settings, organization and the manifest to plugin-structure, Model Context Protocol servers to mcp-integration, and event-driven automation to hook-development. Together these seven come with plugin-dev, the Plugin Development Toolkit in the `claude-plugins-official` repository.